**I'm new to the Plugins API and I'm looking at the URL for setting an installation setting. It has two placeholders. What goes in each one?**

The path of Set Plugin Installation Setting, part of the Plugins API for Claude Enterprise organizations, is `/v1/organizations/plugins/{plugin_id}/installation_settings/{target}`. Replace `plugin_id` with the Plugin's ID, which starts with `plugin_`. Replace `target` with whoever the setting is for. The literal word `organization` writes the Plugin's organization-wide setting, while an RBAC Group's ID, which starts with `rbac_group_`, writes that group's own setting. An organization-wide write looks like this:

```
POST /v1/organizations/plugins/plugin_01JyHfbRkZvD1gW7oTqXc3Ne/installation_settings/organization
```

Be aware that writing to `organization` stops the Plugin from inheriting its marketplace's default.